**Worked example: preparing for a client meeting with the Wealthbox connector**

An advisor whose firm keeps its client records in Wealthbox, a CRM (customer relationship management system) for financial advisors, has added the Wealthbox connector from the Claude marketplace. The advisor asks Claude to prep for a client meeting, one of three sample requests on the connector's listing. The other two are following up on a deal and updating a record. According to the listing, Claude works directly against the firm's live CRM data.

The advisor's questions line up with abilities that the listing describes:

- **Who is the client?** The connector searches and updates contacts. GetContact is among its retrieval tools.
- **What is scheduled?** It checks calendar events and meetings tied to any client. GetEvent and GetMeeting are both listed.
- **What was recorded earlier?** Notes can be reviewed and added, and GetNote is the matching retrieval tool.
- **Where does a deal stand?** Opportunities are tracked across the pipeline. Three tools refer to them: GetOpportunity, GetOpportunityPipeline and GetOpportunityStage.
- **What work is open?** Users can look up or create tasks and manage projects and workflow templates. The retrieval tools here include GetProject and GetRepeatingTask.

Three further retrieval tools concern custom data: GetCustomFieldValue, GetCustomObject and GetCustomObjectType.

When the meeting is over, the advisor can stay in Claude and ask it to add a note, create a follow-up task or update the client's contact record.